`sandbox.network.httpProxyPort` and `sandbox.network.socksProxyPort` in a computer's managed settings are ignored by Claude Code while a developer is signed in to an Enterprise Admin Console organization. The console can't set them either, so sandboxed commands no longer go through the company's proxy. An admin who wants to limit the hosts those commands reach uses **Allowed egress hosts** on the console's **Capabilities** page. That list doesn't limit Bash commands on native Windows or where the sandbox can't start.